No more than several hundred subjects is the usual size of the controlled studies that test whether a drug is effective for a particular indication in patients who have the disease or condition, and that identify its common short-term side effects and risks. These typically well controlled and closely monitored studies make up Phase 2, according to the text of 21 CFR 312.21 quoted in FDA-Clinical-Protocol-Template.md in Anthropic's anthropics/healthcare repository.